An application that calls a retired model through Claude Models on Google Cloud (Google managed) and supplies at least one tool can budget 313 or 315 tokens for the automatic tool use system prompt. The lower number goes with a `tool_choice` of `auto` or `none`, the higher with `any` or `tool`. Three models have these counts: Claude Opus 4.1, Claude Opus 4 and Claude Sonnet 4. Each is retired apart from that Google Cloud offering, and only Claude Opus 4.1 additionally remains on Bedrock.